**Retry logic replays a truncated Claude reply and gets rejected**

*When `stop_reason` is `max_tokens`, my retry code appends whatever came back and calls the Claude API again so it can carry on. Sometimes that retry returns a 400. What should it do instead?*

If the response was cut off during thinking, your retry ends with an assistant message whose last block is thinking. The API refuses a request that ends that way:

```text
messages.{i}: The final block in an assistant message cannot be `thinking`.
```

You have two fixes. One is to add a `user` message after that assistant message. The other is to remove the cut-off message and send the request again with a higher `max_tokens`. Thinking and text share that limit, so a value sized for the answer alone is often too small on a hard request.